**Q: I've been on Claude Max 20x for a while and now I keep seeing something called Ultra. Is my plan being discontinued? Do I have to resubscribe and pay more?**

No resubscribing is needed, and your price stays the same. The Max 20x plan is now called the Ultra plan. Existing Max 20x subscribers move to Ultra automatically, with no price change, so the transition happens without any action from you. Under the Ultra name, the plan includes 10 times the Pro plan's usage every week, and verified accounts have no five-hour limit. Anthropic verifies Ultra accounts automatically; until yours is verified, a temporary limit applies.